# Code review: labels for Compliance API activity types

A Python change maps activity types from `GET /v1/compliance/activities` to dashboard labels.

```python
LABELS = {
    "tunnel_token_rotated": "Token in tunnel_token_id was invalidated",
    "rbac_role_grant_updated": "Capability is now active on role",
    "scoped_api_key_updated": "Scoped key renamed",
    "service_key_revoked": "Service deleted",
    "step_up_credential_enrolled": "Extra identity check passed",
}
```

**`tunnel_token_rotated`.** The label points at the wrong token. When an MCP tunnel's Cloudflare connector secret is rotated, `tunnel_token_id` holds the id of the newly issued token. The previous token is the invalidated one, and this activity omits its id.

**`rbac_role_grant_updated`.** This overstates the record. An admin either requested a capability grant for an RBAC custom role or removed it. Whether the grant is in effect is reported separately.

**`scoped_api_key_updated`.** A rename is one of two cases; the type also covers a change in activation state. Deletion has its own type, `scoped_api_key_deleted`.

**`service_key_revoked`.** This type concerns an org service key and pairs with `service_key_created`. The service itself is covered by `service_created` and `service_deleted`.

**`step_up_credential_enrolled`.** The label confuses the credential with the check. Step-up authentication is an additional identity check that confirms a sensitive action, logged as `step_up_authentication_succeeded` or `step_up_authentication_failed`. The `step_up_credential_enrolled` type means that a passkey for those confirmations was enrolled, and `step_up_credential_revoked` means that one was removed.

Suggested version:

```python
LABELS = {
    "tunnel_token_rotated": "Connector secret rotated; tunnel_token_id is the new token",
    "rbac_role_grant_updated": "Capability grant requested or removed",
    "scoped_api_key_updated": "Scoped key renamed or activation changed",
    "service_key_revoked": "Service key revoked",
    "step_up_credential_enrolled": "Passkey enrolled for sensitive actions",
}
```